**Added hosts: where their certificate comes from**

An added host is a Docker Compose host of a Claude Enterprise MCP tunnel other than the first host. When it needs its certificate back after losing `data/`, it gets a copy from the first host, except when it uses your own server certificate, which you copy in directly. Setup is not a recovery tool on an added host. Run there, it can put a second certificate authority (CA) on the tunnel and replace the certificate on that host.